**Reply to a status update that says "new arm: cheaper and better"**

Thanks for the results on the Claude API migration. An arm is one configuration in our cost-reduction eval, and I can't count this one yet. Three things need answers.

**Which model served the requests?** Your sheet copies the model id from the config. Please log the id returned in each API response instead, since the config only records what we asked for. I also need confirmation that usage fields are present for every case, which means running on an eval surface that reports them. Finally, check whether scoring retries automatically and passes a case on either attempt, and disable that if so. These checks are the wiring receipts, and a result that lacks them is not evidence.

**On what basis is the cost computed?** The sheet doesn't say. The pricing basis covers which price sheet applies, whether the accounting is cache-adjusted, and whether rates are promo or standard. It should have been locked and stated before the search began. A single run can report costs that differ severalfold across bases. Cached input bills below fresh input, at a rate that depends on the model, so cache-adjusted and flat accounting pull apart quickly when cache rates are high. If the incumbent was priced flat and the candidate cache-adjusted, part of your saving comes from bookkeeping.

**Has anyone audited the grader?** Grading errors can inflate an apparent gain. In one measured case, re-grading reduced a claimed +9-point win to +3. Please re-grade before we quote the score difference.

Send the sheet back with response model ids, per-case usage, the stated basis and the re-graded scores, and we can compare the arm against the incumbent.